**Say my skill clears all the checks when I package it. What do I actually get out the other end? I'm wondering whether my scripts and reference docs come along or get flattened into one pile.**

You get a single .skill file named after the skill, for example `my-skill.skill`. This is the output of `package_skill.py`, the packaging script of the skill-creator skill in Anthropic's anthropics/financial-services repository, and it is produced only if the script's automatic validation passes. The package includes all of the skill's files, so bundled resources such as those in `scripts/` and `references/` travel with SKILL.md. Nothing is flattened: the file maintains the proper directory structure for distribution.